**Q: We're trying to work out which process to automate next. If I connect Scribe to Claude, can it actually help with that, or have I misunderstood?**

It can, and that is one of the two purposes named in the Claude marketplace listing for Scribe MCP, the connection between Claude and Scribe. With Scribe MCP connected, Claude can do three things: search Scribe guides and documents, explore mapped workflows, and review ranked automation opportunities. The listing says these capabilities "help you decide what to automate next or give agents grounded context." Supplying AI agents with grounded context is therefore the second stated use. Whatever Claude reviews is limited by your existing Scribe permissions, so it sees only the teams, documents and workflows that are visible to you.